Shoppers abandon the chat window on Omar's furniture site because replies take too long. He picked his Claude model without testing any others and never revisited the decision.

His problem is latency, the delay before a response arrives, and model choice is one lever. According to the evaluation recorded in the Claude Cookbook's retrieval augmented generation guide (July 2, 2024), when latency matters you should choose a Claude model that balances speed against capabilities. An answer graded correct in that run cited Claude 3 Haiku, Sonnet and Opus as examples.

The approach is to evaluate models against the specific use case. Omar can try candidate models on real shopper questions and check two things: whether responses arrive within his latency requirement, and whether quality stays at the level his shoppers need. The right model satisfies both conditions.